**Q: I've been reading through how the Claude for Manufacturing skills pass work around. What does trade-study-report say about handoffs, memory and approver names?**

The trade-study-report skill gives Claude three rules, all per `../../shared/replies.md`. A record handed to another skill is saved and summarised, never pasted into the reply as raw YAML. Memory blocks are written where the plant's memory lives. The name on an approval is asked for, never taken from the account in use. The handoff rule sits alongside a separate one for the documents the skill produces, such as the decision memo, which are printed in full in the reply.